A tutoring agent in Claude Managed Agents might begin a session as a patient explainer and later need to act as a strict examiner. The top-level system prompt comes from the `system` field on the agent definition, and that value stays the same for the session's whole lifetime. New personas, revised constraints and runtime-fetched context therefore travel another way: as an event sent to the session that appends system-level context. That event is `system.message`. It depends on the agent's primary model, and an unsupported one such as Claude Sonnet 5 causes the event to be rejected.